McAfee is a listing in the Claude marketplace on claude.com. Its one-line description reads "Instant scam protection for messages, links, and more." According to the listing, McAfee brings real-time scam detection directly into Claude, with the stated aim that users know what to trust before they click.